**Getting a CA fingerprint as lowercase hex without colons**

To record which certificate authority (CA) a Claude Enterprise MCP tunnel is leaving, you want its SHA-256 fingerprint as one unbroken lowercase hex string. Change to the directory that contains the CA's certificate, `ca.crt`, because the command reads the file by that relative name. This OpenSSL pipeline produces the string:

```bash
openssl x509 -in ca.crt -noout -fingerprint -sha256 | cut -d= -f2 | tr -d : | tr A-F a-f
```

Record the result when you start replacing the CA of a server certificate that you supplied.